**Worker pools with different keys**

Some backends spread the turns of one conversation over several workers, each configured with its own workspace or, on Claude Platform on AWS, its own IAM role or user. If the Claude Messages API is holding that conversation as a message thread (beta), all of its turns should go out with the API key, workspace and AWS identity used at creation. A follow-up sent by another organization, workspace, user or service account is one cause of the 404 error code `thread_not_found`.